After reading a finding and its evidence, an administrator may decide that risk detection was wrong to flag a Claude Managed Agents agent. A mistaken flag can be set aside, but the decision is final because there is no way to reverse it. To go ahead, find the row for the session, open its ⋯ menu and choose **Dismiss session**.